**Q: Can the AWS config live somewhere other than `~/.aws` for Claude Desktop SSH sessions on Bedrock?**

Yes. Point `inferenceBedrockAwsDir` at a folder under the user's home directory, for example `~/corp-aws`, but not at the home directory itself. The key covers the SSH host and the device alike, so the device's AWS files have to be in that folder too.

If you set another folder and leave `inferenceBedrockProfile` unset, the Claude Code engine uses the profile `default`. A single sign-on profile is the exception and should stay in `~/.aws`. Signing in with the host's profile on Amazon Bedrock needs Claude Desktop 7.37095.0 or later and a Linux or macOS host.